**We're on a Team plan. Can we script our Claude Tag Slack settings through the API?**

Only if your organization is a Claude Enterprise organization. The Claude Tag API, which reads and changes how Claude is configured in Slack channels and workspaces, is available to Claude Enterprise organizations and no others. It is also in beta, and its beta header value is `experimental-claude-tag-2026-10-21`. So there are two things to confirm before you write any automation: that your organization is on Claude Enterprise, and that your requests use that exact beta header value.